**Why one dashboard shows different numbers to different people**

Suppose you and a teammate open the same dashboard published from Claude Code and see different pull request lists. That follows from the default for connector-backed artifacts, pages on claude.ai that call MCP connectors when viewed: each call goes through the viewing account's own connected tools. The setting that routes shared calls through the publisher's account instead is called live sharing. Review what the dashboard displays before you share it with that setting on. Artifacts can call connectors on Pro, Max, Ultra, Team, and Enterprise plans, starting with Claude Code v2.1.209.